**Q: I need to plan staff time. If Claude for Manufacturing recommends an API wrapper or a database view, which parts fall to my engineer and my DBA?**

Your engineer handles the wrapper's deployment, and your database administrator (DBA) handles the view. These are Tiers 3 and 4 of the access ladder in the plugin's custom-connector skill.

For a Tier 3 API wrapper, the skill produces the API assessment, the scoped surface design, the generated wrapper code, the field mapping and deployment instructions. An engineer then reviews, deploys and hosts it.

For a Tier 4 database view, the skill produces the view definition or SQL, the field mapping and the access request to hand the DBA. Your DBA creates the view and grants read access.